**Self-test: the Security posture results endpoint**

The Compliance API endpoint for Security posture returns current results for the controls (recommended settings or practices) that the claude.ai Security posture page evaluates.

**1. Name the three conditions under which an organization's Security posture data reaches the Compliance API.**
The organization is on Claude Enterprise, Security posture is available to it, and its parent organization has the Compliance API enabled. A Compliance Access Key with the matching scope is needed in addition.

**2. All three conditions hold and the page is on. Is a 404 still possible?**
Yes. Some organizations get 404 from the endpoint even then.

**3. Which field holds a control's result, and what can it contain?**
The `rating` field, with one of four values: `passed`, `failed`, `not_attested` or `descriptive`.

**4. Which two fields identify the control?**
The `id` field gives the identifier, such as `allowed_invite_domains`, and `display_name` gives the display name.

**5. An engineer counts fewer controls in the response than on the page. Is the integration broken?**
Not necessarily. The response leaves out some controls, and it leaves out some attestations (people's recorded statements about controls). For that reason the page, the endpoint and the Activity Feed do not always agree.

**6. An automatic control is attested as Completed while its check fails. What does the response show?**
It shows `failed`, although a Completed attestation in effect normally counts as Passed.

**7. Does `passed` prove that a control is in place?**
No. An accepted risk in effect counts as Passed on an automatic or manual control even though the control is not in place.